Claude Code 2.1.326, a release of Anthropic's agentic coding tool for the terminal, reworded three error messages. The `CERT_SIGNATURE_FAILURE` connection error now names a possible cause after a CA (certificate authority) renewal and says what IT can change. When a team's pooled group budget is used up, the message now says when the budget resets. The error shown when the API refuses a Console sign-in now says to run `/login`, where it previously pointed to an admin setting.